A rate of 15.3%, made of 12.4% Social Security and 2.9% Medicare, is applied not to a self-employed owner's whole net profit but to 92.35% of it. The missing 7.65% reflects the employer-equivalent deduction. Social Security stops at the wage base, which was set at USD 176,100 for 2025, and half of the resulting tax can be deducted, lowering taxable income.

```
SE tax base     = net profit × 92.35%
SE tax          = SE tax base × 15.3%
```

This is the self-employment (SE) tax formula, with 2025 figures, in the tax-season-organizer skill of Anthropic's Small Business plugin.